**Q: I came across something called Versori Skills while browsing Claude plugins. Is that one of Anthropic's own?**

No, Versori Skills is made by Versori. It is a plugin listed in the Claude marketplace on claude.com, where the listing names Versori as its maker. The plugin provides skills for building data integrations, and it is tied to two things: the Versori platform and the versori-run SDK (software development kit). The skills are meant for someone who builds integrations with that platform and that SDK and wants Claude to help with the work.